# Two layers of control: the Claude Desktop policy and Claude Code's managed settings

An organization that deploys Claude Desktop works with two separate sets of configuration. Claude Code's managed settings govern Claude Code, which appears in the app as the Code tab. The Claude Desktop policy is a device management policy for the app itself.

IT teams deliver the Desktop policy differently on each platform. On macOS it travels through MDM, in the `com.anthropic.claudefordesktop` preference domain, with tools like Jamf or Kandji. On Windows it is group policy, stored in the registry at `SOFTWARE\Policies\Claude`. On Linux it is a JSON object in `/etc/claude-desktop/managed-settings.json`, a root-owned file that is not Claude Code's managed settings file; Desktop refuses it when anyone besides root can write to the file or its folder. Policies can turn the Claude Code feature on or off, and on macOS and Windows they can control auto-updates.

The distinction matters most for sign-in. With `forceLoginMethod` and `forceLoginOrgUUID` set only in Claude Code's managed settings, a developer already using a Claude API key or Claude Console account in the app can keep running Code tab sessions on it. Adding `forceLoginOrgUUID` with your claude.ai organization ID to the Desktop policy (in `HKLM` on Windows) ends that at the next launch, unless the policy itself selects the Claude API.

The opposite restriction has a similar gap. `forceLoginMethod` set to `"console"` in managed settings leaves local Code tab sessions open to claude.ai accounts. Setting `forceLoginOrgUUID` there to Console organization IDs only prevents those sessions from starting, yet Chat still works with that account. Closing both paths takes a third-party (3P) deployment of the whole app with Claude Console sign-in.